**Troubleshooting: `axt-verify` exits with status `1` after a signing key change**

*Applies to:* `axt-verify`, the tool for verifying an organization's Access Transparency log (beta, served through Anthropic's Compliance API).

**Symptom.** A scheduled run that used to pass begins failing with exit status `1` on the date a new key replaced the log's ECDSA signing key.

**Cause.** An `axt-verify` release knows only the keys built into it and does not read keys from the API. A release that lacks the key now in use fails with status `1`.

**Why an idle log is affected too.** Anthropic does three things on one day, called the switch date. It begins signing with the new key, it publishes the `axt-verify` release containing that key, and it reissues each organization's latest checkpoint (the signed statement of the log's size and root hash) under the new key. Logs that gained no entries are included in the reissue.

**Fix.** Upgrade on the switch date. Running the release that matches the key in use clears the failure. Teams with a custom verifier prepare earlier, by adding the new fingerprint and its switch date before that date arrives.

**A change that needs no upgrade.** The ML-DSA-65 key that signs alongside the ECDSA key from February 5, 2027, is an addition and does not replace it. People running `axt-verify` have nothing to do for it.

**When to report.** A checkpoint that fails the signature check counts as a verification failure. Report it to your Anthropic account representative or to Anthropic support at https://support.claude.com.